An esports league's developer likes strict types, so she declared one type for "Slack channel ID" and used it for filters, payloads and parsed results in the tool that administers Claude across team channels. The type now holds two incompatible kinds of value.

The Claude Tag API, a beta for Claude Enterprise organizations that manages Claude Tag in Slack, gives `slack_channel_id` and `slack_workspace_id` a meaning that depends on position. As a query parameter, each one is Slack's own ID. Inside a request body or a response, each one is the `id` that the Claude Tag API issued.

She should split the type in two. When she needs Slack's own value from a body or a response, it is always under `slack`, as `slack.channel_id` or `slack.workspace_id`, and that is the value to reuse in a query parameter.